Three small firms set their own controls around Claude. Redaction of personally identifiable information (PII) and a registry of all Claude workflows preceded staff rollout at HireEffect, a 20-person Dallas back-office firm that handles clients' payroll data. Each prospecting email still gets a human "send" at a New Jersey husband-and-wife branding agency with an automated proposal-to-contract flow. Every Claude-generated summary is reviewed by new hires, as training, at Indianapolis's KBSO Consulting, a women-led engineering firm of 40 people. Anthropic's Lina Ochman cited them on September 10, 2026 to show that the most advanced adopters deliberately keep a person in the driver's seat.